Code that handles prompt cache miss results from the Claude API has two groups of cases to cover. Either cache diagnostics located a divergence in the model, system prompt, tools or message history (`model_changed`, `system_changed`, `tools_changed`, `messages_changed`), or it yielded no comparison at all (`previous_message_not_found`, `unavailable`). These six strings are the possible values of `type`, the discriminator to branch on in the response's `diagnostics.cache_miss_reason` union.